The team behind a warehouse scheduling tool is drawing up its roadmap through spring 2027. Their planner runs on Claude Fable 5.1, and the product manager asks whether the model could be switched off in the middle of that period and force an emergency rewrite.

Two lifecycle facts answer the question. The status of Claude Fable 5.1 (`claude-fable-5-1` on the Claude API) is Active (legacy): it can still be used, although Claude Fable 5.2 is the current Fable model. Its retirement will come no sooner than September 1, 2027, one year after its release on September 1, 2026. That date is the earliest possible retirement and does not announce a shutdown day. A roadmap ending in spring 2027 falls before it, so the team can schedule a move to Claude Fable 5.2 as planned work.